A team running an invoice-processing agent uses one database account to apply schema changes and a different one for the running servers. After moving to a new version, the servers won't start, because their account has no privileges on the newly created tables.

In self-hosted Claude Managed Agents, a separate database role for migrations adds a step to every upgrade. The servers need privileges on new tables to start, and one setting names the role that should receive them:

* **Kubernetes:** set `migrate.grantTo` in the server values file.
* **Docker Compose:** set `store.migrate_grant_to` in `compose.config.yaml`.

The value is the role that the servers use, which in this setup differs from the role that runs migrations. The team makes the change in the new release's files and repeats the step each time it upgrades.